To change the settings of just one sub-agent in a `/math-proof:siege` run, a user puts a copy of it under its bare name, for instance `math-proof-worker`, in their own agents directory or the project's. That copy takes precedence by design. The orchestrator prefers a bare name whenever the agent list shows one and falls back to the scoped form, such as `math-proof:math-proof-worker`, when it does not. One role may run under a bare name while the others stay scoped, and state.md notes each choice. This per-seat naming rule is part of the math-proof plugin's siege skill.